**A 403 when listing a Claude Tag Bundle's credentials**

An HTTP 403 from `GET /v1/organizations/claude_tag/bundles/{bundle_id}/credentials` does not identify its cause by status alone, because four named errors share that status. They are `organization_level_scoped_api_key_required`, `compliance_configuration_restricted`, `claude_tag_writes_not_enabled` and `api_key_scope_missing`. This set is the list of specific codes for the Claude API's beta List Bundle Credentials endpoint for Claude Tag. Error handling should also allow for the general HTTP errors, which any method can return.